**skill-creator**

`skill-creator` is a skill from Anthropic that helps you write and test other skills for Claude. For testing, it takes a set of test prompts that you agree on, runs your custom skill on them, shows you the results, and helps you revise the skill afterward. It answers a question that casual testing cannot: a handful of trial prompts tells you only that the skill loads, while `skill-creator` lets you check whether Claude's answers actually improve with the skill.